**A wildcard write grant conflicts with a read-only entry**

This body is rejected, and none of it is stored:

```json
{"repositories": ["acme/*"], "read_only_repositories": ["acme/docs"]}
```

The write access entry `acme/*` covers `acme/docs`, so the read-only list can't name it in the same request. Listing `acme/*` beside `acme/api` under write access fails as well. So does sending a single list with an added entry that covers a repository the Bundle holds in the other list, which is why a move includes both lists. These refusals come from Update Bundle Repositories, the beta Claude Tag API request available only to Claude Enterprise organizations.